**Q: I've built a few MCP servers with nothing but tools. Now my front end needs data from the server to show on screen. Should I add another tool for that?**

A resource fits better. Among the three primitives of a Model Context Protocol (MCP) server (tools, resources and prompts), resources are the one to use when you need to get data into your app or its UI.

The reason is control. Claude decides when a tool is called, and Claude consumes the results. With a resource, your application code decides when the data is fetched and how it is used, which is what a front end needs when it has something to display. Keep tools for extending Claude's capabilities, and expose the data that your interface needs as resources.